# Bringing CRM state into Slack with Claude Tag

Sales and customer-success teams keep their records in a CRM and talk about those records in Slack. Claude Tag can pull account and deal state from a connected CRM into the Slack channel where the team is already discussing the customer. Three typical results are an answer about an account posted in a thread, a brief before a call, and a pipeline digest scheduled to arrive each week.

## Two terms

A **deal** is a sales prospect tracked in a CRM like Salesforce or HubSpot. The word *opportunity* means the same thing. An **account** is a customer record. Requests to Claude Tag can be about either one: the state of a single named account, or a set of deals, such as those stuck at a given stage.

## How a request runs

A deal-state prompt is a Slack message addressed to `@Claude` and pasted in the account or deal channel. Claude draws on two inputs, the connected CRM and the discussion in the channel. It posts progress in the thread of that message, and the finished result goes in the same thread. The wording of the prompt determines what comes back, whether that is one account's state, a pre-call brief or a scheduled digest.

## The required connection

All of this depends on the channel having a Go-to-market connection. Salesforce, HubSpot and Gong are examples of that type. The connection is required for this use case because it is what pulls the account and deal records.